**My grader returns True or False for each answer from Claude. How do I turn those into one overall score?**

Collect the grades in a list and compute the percentage that passed. The Claude Cookbook recipe "Building evals" (March 3, 2024) shows this in Python for its code-graded eval:

```python
def grade_completion(output, golden_answer):
    return output == golden_answer

grades = [
    grade_completion(output, question["golden_answer"])
    for output, question in zip(outputs, eval, strict=False)
]
print(f"Score: {sum(grades) / len(grades) * 100}%")
```

`outputs` holds Claude's completions, and `eval` holds the test items, each with a `golden_answer` (the reference answer). The call `zip(outputs, eval, strict=False)` pairs each completion with its question. Dividing `sum(grades)` by `len(grades)` and multiplying by 100 gives the score. The recipe's leg-counting example, whose code sets the model to `claude-opus-4-8`, has three questions and printed `Score: 100.0%`.